**`helm upgrade cma` for the egress gateway's sandbox side**

In self-hosted Claude Managed Agents on Kubernetes, this command applies the sandbox-side settings of the egress gateway, the proxy between sandboxes and the internet, after you edit `cma-values.yaml`:

```bash
helm upgrade cma kubernetes/chart --namespace cma -f cma-values.yaml --wait
```

Run it from the top directory of the installed release's archive. It can stop on a conflict over `.spec.replicas`. In that case, scale the dispatcher to one replica and repeat the upgrade:

```bash
kubectl -n cma scale deployment cma-dispatcher --replicas=1
```